A developer whose Zoom Meeting SDK integration on Windows is misbehaving can run a short set of checks before committing to deep debugging. Those checks are collected in `RUNBOOK.md` in the `meeting-sdk/windows` skill of the Zoom plugin, a partner-built Claude plugin kept in Anthropic's `knowledge-work-plugins` GitHub repository. The document is titled "Meeting SDK Windows 5-Minute Preflight Runbook", and it is meant to come first, ahead of a detailed investigation.